Aisha runs internal tools for a sales team and is building a tiny panel that shows the current meeting's topic and the user's name. While registering it, she reaches the page of permissions and wonders which one her sample needs. For the Hello World Zoom App in the Zoom plugin for Claude, the quick start adds a single scope. A scope is a permission that the app is registered with. In the Zoom Marketplace, she opens her app, switches to the Scopes tab, and adds:

```
zoomapp:inmeeting
```

This is the third of the quick start's four Marketplace steps, coming after copying App Credentials into `.env` and filling in the Feature tab, and before the local test. The sample's frontend shows meeting and user details when its running context is `inMeeting` or `inWebinar`, using `getMeetingContext` and `getUserContext`.